For a directory change in one Claude tool call to hold in the next, both commands must execute inside the same shell. If the first is `cd /tmp && pwd` and the second is `pwd`, the second should report `/tmp` as well. An application implementing the Claude API bash tool gets this behavior by launching bash once and reusing it for all commands. The Python mechanism is a single `subprocess.Popen` call that runs `/bin/bash` with `stdin=subprocess.PIPE`, `stdout=subprocess.PIPE` and `text=True`.